**Bash tool input fields: `command` and `restart`**

The Claude API bash tool (`bash_20250124`) has two input fields, which a supported model such as `claude-opus-5-6` sets when it calls the tool. `command` is the bash command for the application to run, and it is required unless `restart` is used. `restart` is optional and is set to `true` to restart the bash session.

Running a command:

```json
{"command": "ls -la *.py"}
```

Restarting the session:

```json
{"restart": true}
```